Lena hunts bug bounties on her own. She asked Anthropic for fewer cyber safeguard interruptions on Claude and was turned down. She wonders whether she has lost Claude altogether and whether she can try again tomorrow.

A denial from the Cyber Verification Program (CVP) doesn't remove her existing access. Applicants who aren't approved can keep using the generally available Claude models, along with any CVP tier they did get approved for.

Reapplying is possible after seven days, so tomorrow is too soon. A second attempt is the best option when something has changed or when she can provide stronger evidence. Before resubmitting, Lena should check two things: that she is applying from the right account, and that she completed the right kind of verification, business or individual. Since she applies for herself, individual verification is the correct type, and it allows Defense Access only.